An upgrade of a classic Claude project, the earlier folder-style kind on Team and Enterprise plans, archives the original when it creates the redesigned project. The archived original can be restored later. Restoring has a limit: anything done in the new project doesn't move back into the restored classic project.